**Claude quoted the page but says it can't open the link**

In Slack, Claude Tag may cite text from a web page and then report that the same link won't open. Both can be true. The quoted text arrived as part of the search results, which include content from matching pages. Visiting the URL itself requires a request from Claude's sandbox to that host, and the host has to be allowed first, no matter whether the link came from a user's message or from the results. The first action is web search; the second is a fetch.